**`--append-system-prompt` in a self-hosted wrapper, v2.1.283 or later**

`--append-system-prompt` lets a wrapper script add its own instructions to sessions in a Claude Code self-hosted environment (public beta, Team and Enterprise plans) on v2.1.283 or later. The wrapper, which the runner starts in place of the Claude Code binary, leaves the control plane's prompt file flags untouched in `"$@"` and supplies only its own text. Claude Code uses both, the control plane's prompt first.

```bash
exec "$CLAUDE_RUNNER_CLAUDE_BIN" "$@" --append-system-prompt "$(cat /opt/team-instructions.md)"
```

That text is still one argument, so on Linux, once it reaches 128 KB, it belongs in the runner image's `CLAUDE.md`.